**Creating, reading, changing and removing a Zoom Contact Center queue**

To add a queue in the Zoom Contact Center API, send POST to `/contact_center/queues`; the operation ID is `queueCreate`. A GET on that same path returns the list of queues and is named `listQueues`. Once a queue exists, its own address is `/contact_center/queues/{queueId}`. Reading it there uses GET (`getAQueue`), modifying it uses PATCH (`queueUpdate`), and removing it uses DELETE (`queueDelete`). The Zoom plugin's Contact Center reference in anthropics/knowledge-work-plugins lists all five under its Queues tag.